A freelance developer who builds booking sites has to quote a client for a month of coding help. She normally works with the Fable models in Claude Code, Anthropic's agentic coding tool, and after updating she wants to know which model she now gets and what it costs.

Claude Code 2.1.321 added Claude Fable 5.2, whose model ID is `claude-fable-5-2`, and made it the default Fable model. Its context window is 1M. The price is $8/$40 per Mtok (million tokens), and cache reads for Fable 5.2 cost $0.20/Mtok. That cache figure belongs to this model alone, because the price of a cache read differs by model. For her quote she uses those Fable 5.2 numbers, since it is the Fable model that became the default in that release.